The "Admin/Account Guidance" part of the Zoom Plugin's Video SDK licensing reference covers requests phrased as "assign license" or "enable feature" for the Zoom Video SDK. It says the answer is typically two confirmations: check the account or admin configuration in the Zoom portal or Marketplace, and check that the SDK credentials are from the correct account. It adds in parentheses that the fix is often configuration and not a code change. The Zoom Plugin is a partner-built plugin for Claude.